"Primary thread" is the term Claude Managed Agents (beta) uses for the session-level event stream of a multiagent session, where a coordinator agent delegates to other agents that each run in their own thread. The primary thread carries the coordinator's trace. It is also returned by `GET /v1/sessions/{sid}/threads` next to the subagents' threads, as an ordinary `SessionThread` object. One field identifies it there: its `parent_thread_id` is null.